**Puzzling timing: the downgrade turn looks clean apart from a model drop, then the next Claude Fable 5.1 turn reports `system_rerendered`. Why one turn late?**

Something in your `system` text changed at the switch and stayed changed, for instance a prompt built from whichever model answered last, or a fallback banner that never gets removed. On the downgrade, the older model cannot read the Claude Fable 5.1 `thinking` blocks, so they are dropped before any prefix comparison and that turn reports only the model drop.

Once Claude Fable 5.1 is back, it receives blocks minted under the old text alongside the new text, and the Claude API reports the break on that first turn. A persisting tool-list change behaves the same way, showing as `tool_set_changed` or `tool_schema_changed`.